**`MessageParam` copies and `mcp.ToMessage`: two runtime changes in the Claude API Go SDK v2**

`MessageParam` in v2 holds a pointer to its role's message, so a copy and its original refer to the same data:

```go
duplicate := message
duplicate.OfUser.Content = blocks // message changes too
```

With v1, setting `duplicate.Content` touched the copy alone. `mcp.ToMessage` changed as well. It returns an `*mcp.UnsupportedValueError` when the role is anything other than `user` or `assistant`, while v1 copied whatever role it received into the message.